`usage.output_tokens_details.thinking_tokens` is a field in a Claude API response that meters thinking spend directly. With it, a cost profile can state how many tokens went to thinking as a measurement and not as a guess. The field is usable only where the response carries it, so its presence should be checked and not assumed. In an application that logs `response.usage` per request, it is one of the fields that sharpen the picture of where tokens go.